**The Law Student Plugin: Scope and Setup**

Law Student is a plugin listed in the Claude marketplace. According to its listing, it drills students Socratically (by questioning them), briefs cases, builds outlines, runs bar prep sessions tuned to the student's jurisdiction, grades practice in IRAC (the issue, rule, application, conclusion format) and plans the study schedule. The listing attaches one limit to all of this work: the plugin does it "without ever writing it for you."

The marketplace page names six included skills: bar-prep-questions, case-brief, cold-call-prep, cold-start-interview, customize and exam-forecast. Two of them concern information about the student rather than a particular study task.

The first is cold-start-interview, an about-you interview combined with a materials intake. It asks about the student's classes, bar jurisdiction and learning style, where the choice is between drill-me and explain-to-me. The materials it covers are past outlines, graded essays, old exams, MBE (Multistate Bar Examination) sets, syllabi and papers.

The second is customize, which offers guided customization of the law-student study profile. A student who needs to alter a single item can do so there and skip a repeat of the whole cold-start interview. Current classes, learning style and outline preferences are among the settings that it adjusts. A student whose courses have changed, for instance, can update the class list through customize.